# Code review: a Purview label check on Claude Compliance API file metadata

The Python function under review reads `meta`, the parsed JSON from `GET /v1/compliance/apps/chats/files/{claude_file_id}`. It inspects `purview_sensitivity_labels`, which holds the Microsoft Purview sensitivity labels that the file had when it was uploaded.

```python
def is_labeled(meta):
    return meta["purview_sensitivity_labels"]["type"] == "found"
```

**Comment 1: this crashes on null.** The value is one of Found, NotApplicable, Unreadable, NotChecked or null. Null is returned when no answer is available, for instance when Anthropic had not enabled the field for the organization at upload time, and it is always returned for a project file.

**Comment 2: `found` is not enough.** A `found` result with an empty `labels` list means that the file had no label, and it is the only result with that meaning. The current code would report such a file as labeled. The rule has to test the entries of `labels` as well as `type`.

**Comment 3: `False` hides too much.** Every other `type` falls to `False`, which reads as "unlabeled". A `type` that the code does not recognize must be treated as an answer that is not known.

**Comment 4: limit what callers conclude.** The values come from unsigned text inside the file. They are a signal to alert on and do not prove how the file is classified.

Suggested rewrite:

```python
def label_status(meta):
    result = meta.get("purview_sensitivity_labels")
    if result is None or result["type"] != "found":
        return "unknown"
    return "labeled" if result["labels"] else "unlabeled"
```